**Sensitivity label list and default retention in Claude for M365**

The sensitivity label list that Claude for M365 keeps in local storage is removed when the user signs out. A list that is 7 days old is also removed, the next time the add-in reads it. Any local data that has no retention rule of its own follows the default: it is kept until the user deletes it or the browser profile is wiped.